`threads-conversation-quality` is a skill in Threads Insights - Automations.app, the Threads analytics plugin that Automations.app lists in the Claude marketplace. The skill assesses whether Threads generated meaningful conversation. It sets that outcome against passive views or likes, so the assessment turns on which of the two kinds of response Threads produced.